**Q: Isn't `/simplify` in Claude Code just an alias for `/code-review --fix`?**

It was, briefly. Claude Code 2.1.152 (May 27, 2026) made `/code-review --fix` apply review findings to your working tree after the review, surfacing reuse, simplification and efficiency suggestions. That release also made `/simplify` invoke `/code-review --fix`.

One day later, Claude Code 2.1.154 (May 28, 2026) separated them. `/simplify` began running a cleanup-only review covering reuse, simplification, efficiency and altitude, and applying the fixes, instead of running the full `/code-review --fix` bug-hunting review.

Following that change, pick `/code-review --fix` when you want bugs hunted and findings applied, and `/simplify` when you only want cleanup. Both modify your code.